**Worked Example: From Setup to Audit with Axe Accessibility**

Consider a developer who has added Deque's Axe Accessibility plugin from the Claude marketplace and has a web page running on localhost. The plugin supplies the Axe MCP Server, which runs on the developer's own computer, along with the skills `mcp-setup`, `mcp-audit`, `mcp-generate-instructions` and `mcp-usage`. This example uses the first two skills.

**Step 1: Get the server ready.** The developer asks the coding agent:

```
set up Axe MCP
```

This wording matches the description of `mcp-setup`. The same skill is intended for "install axe accessibility tooling", "configure the Axe MCP Server", "connect Axe MCP" and "authenticate axe".

**Step 2: Ask for an audit.** With setup done, the developer types:

```
scan and fix localhost
```

That phrase appears in the description of `mcp-audit`. Other listed ways to ask are "run the accessibility loop", "remediate accessibility until clean", "audit accessibility" and "fix all a11y issues on this page", where a11y abbreviates accessibility. The workflow that the plugin currently powers on the Axe MCP Server has three stages, which its listing writes as scan -> remediate -> verify.

**Step 3: Request a guided test.** The plugin also offers guided tests, and these are available on request. If the page contains a modal dialog, the developer can ask for that test. The other two areas currently covered are keyboard access and interactive elements. According to the plugin's listing, the toolkit is expanding over time.